Under the name Safety Correspondence, the Enterprise Frontier Safeguards (EFS) beta groups three items: Safety Cases, Safety Notices, and your Safety Case Responses. Prompts and responses are never part of it. Reviewing the Safety Cases is your team's job. Safety Correspondence is one of the data categories that can go into customer-owned storage, which is a bucket in your own cloud account.